A volunteer covering for the developer of a food bank's donor thank-you writer opens the logs and finds an unfamiliar Claude API failure. She needs to know what broke and for how long.

The response is the HTTP 429 that the Claude API returns once an organization reaches its tier's monthly spend cap, and its `message` answers both questions:

```json
{
  "type": "error",
  "error": {
    "type": "rate_limit_error",
    "message": "You have reached your API usage limits: your organization has crossed its monthly API usage threshold, set based on your organization's API tier. You will regain access on 2026-09-01 at 00:00 UTC.",
    "details": { "error_code": "enforced_spend_limit_reached" }
  },
  "request_id": "req_018EeWyXxfu5pfWkrYcMdjWG"
}
```

The text opens with "You have reached your API usage limits". The middle says that the monthly threshold, which depends on the API tier, was crossed. The final sentence gives the return time, here 2026-09-01 at 00:00 UTC.